**Will the VS Code extension tell me before a worktree cleanup throws away changes?**

*I'm new to git worktrees and nervous about clicking Allow when Claude wants to remove one. Do I get any heads-up?*

You do in Claude Code 2.1.336 and later. That release, dated December 3, 2026, improved the permission prompts of the Claude Code extension for VS Code so that they warn you before a worktree removal discards work.

A permission prompt is the request that Claude Code shows when it needs your approval for an action, and a worktree is an additional git working folder for a repository. With this improvement the warning reaches you at the prompt, ahead of the removal, so read it before you approve. The release listed this change for the VS Code extension specifically.